`stop_details` on the `session.status_idle` event in Claude Managed Agents is `null` on any turn that wasn't refused. It can also be `null` on a refused turn, one whose response a safety classifier stopped, so a `null` value doesn't prove that the turn went through. Check `stop_reason.type` for `"refusal"` in addition to `stop_details.type`. Streaming refusals for Managed Agents are in beta on the Claude API and Claude Platform on AWS.